Oren wrote a rule for the group `eng-contractors`, but it catches nobody. In his identity provider (IdP), the group is spelled `Eng-Contractors`.

Claude apps gateway policies select users through a `match` block, and group matching is case-sensitive. The four forms work as follows:

- `match: {}` selects every authenticated user.
- `match: { groups: [a, b] }` matches when the JWT's `groups` claim contains any listed group, in the IdP's exact casing.
- `match: { email_domain: example.com }` compares the part after the last `@` in the JWT's `email` claim. It is case-insensitive and accepts one domain per policy.
- `match: { groups: [a], email_domain: example.com }` requires both conditions.

Oren changes his rule to `groups: [Eng-Contractors]`. To restrict it further to one partner firm, he adds `email_domain`, and a user must then satisfy both.